A research assistant realizes she launched a query with the wrong date range and wants to stop it. She also wants to clear the record of an older test run that finished last week.

These are two separate calls in the BigQuery REST API, both listed in the bigquery-api skill of claude-tag-plugins, and both take a `location` parameter.

```
POST   /projects/{p}/jobs/{jobId}/cancel?location=US
DELETE /projects/{p}/jobs/{jobId}/delete?location=US
```

The first is `jobs.cancel`. It is best-effort, so sending it does not guarantee that the job stops, and she can poll `jobs.get` (`GET /projects/{p}/jobs/{jobId}`) to see its state afterward.

The second is `jobs.delete`. It removes the metadata for a finished job, which makes it the right call for last week's test run. For the query still in progress, she uses cancel.